A used bookshop's inventory tool looks up resale prices for an agent. Together with one lookup's result, the developer attaches a new instruction worded "now that you have seen these prices, switch to clearance mode," assuming the prices are read first.

That order isn't assured. In a Claude Managed Agents session with async tools (beta, header `managed-agents-2026-04-01`), a `system.message` that the client sends with a call's result can take effect before the agent reads the script's output. The instruction might therefore apply while the prices are still unseen by the agent.

Sending the two together remains possible. The developer should word the `system.message` so that it makes sense in either order, for example "Use clearance pricing for any title whose lookup comes back under five dollars."